# Matching research questions to the Papers with Code plugin

Suppose a graduate student is starting a literature review in machine learning and wants to know whether the Papers with Code plugin, found in the Claude marketplace at claude.com/marketplace/plugins/papers-with-code, covers her needs. The plugin draws on the public Papers with Code catalog and comes in two parts. One is named Paperswithcode and connects to paperswithcode.co. The other is named pwc-mcp and offers Papers With Code tools for MCP, the Model Context Protocol.

The marketplace listing describes capabilities in two places: a summary of the whole plugin and a short entry for pwc-mcp. The student can check her questions against both.

| Her question | Capability | Where the listing names it |
|---|---|---|
| Which papers address my topic, and what do they say? | Searching and reading AI/ML papers | Summary and pwc-mcp entry |
| What is new or drawing attention? | Discovering recent and trending research | pwc-mcp entry |
| What connects to this paper? | Finding related work and paper lineage | Summary and pwc-mcp entry |
| How is the field organized? | Browsing tasks, methods, conferences and organizations | Summary and pwc-mcp entry |
| How do results rank on a benchmark? | Inspecting benchmark leaderboards | Summary |

All five questions match something that the listing names. The pwc-mcp entry, as displayed, trails off with an ellipsis after "organizations", so the visible text may not be the full list of what its tools do. Benchmark leaderboards are stated as a capability of the plugin as a whole, and the visible text does not assign them to either component.